**`CLAUDE_CODE_RETRY_WATCHDOG` events**

`CLAUDE_CODE_RETRY_WATCHDOG` is the environment variable for unattended retry, which version 0.3.280 of the Claude Agent SDK for TypeScript improved in two ways. A usage-limit wait emits a `rate_limit_event` (with `rejected` and `resetsAt`) as the wait begins. In addition, `api_retry` heartbeats continue while sub-agent work waits.